The **Connect storage** dialog does two jobs in the Claude Console: it gives you the setup file, and it tests your setup. You meet it while configuring an Amazon S3 bucket for customer-owned storage, the feature of Enterprise Frontier Safeguards (EFS, in beta) that keeps a workspace's Sealed Safety Data in your own cloud account. When the dialog's test passes, the bucket can be used in a workspace.